Claude Cowork can handle the feedback logistics of the MVP (minimum viable product) stage, according to Anthropic's Founder's Playbook. The work listed includes building and maintaining user contact lists, running outreach sequences, scheduling feedback sessions, triaging bug reports and tracking iteration cycles, and the same MCP integrations that managed discovery logistics in the Idea stage apply. Cowork can also write a weekly synthesis of what has come in. The guide sets an order for it: the founder reviews the synthesis first, and only afterward asks Claude to catch significant points that were overlooked.